A data engineer's report-building tool, exposed through a Model Context Protocol (MCP) server, takes about twenty minutes. One morning the server finishes the work, but the result never reaches the client, and his only option is to run the whole thing again.

SEP-1686, the tasks proposal created on 2025-10-20, described this problem. At that time an MCP client had no way to explicitly retrieve a tool call's result after completion, so a dropped result meant calling the tool again, which is undesirable for tools expected to take minutes or more. Tasks address it with a task ID that can be used to fetch results later, up to a server-defined duration after completion and only on servers that support the primitive. Tasks were experimental in the `2025-11-25` specification, and the draft specification relocates them to the `io.modelcontextprotocol/tasks` extension (SEP-2663).